The `repository_owner` entry in a federation rule's `claims` checks the owner field of a GitHub Actions identity token directly. Workload Identity Federation (WIF) uses the rule to decide which runs get a Claude API access token, and much of that decision rests on the `sub` claim. Pinning the owner separately serves as defense in depth against edge cases in how `sub` is parsed.

```json
"match": {
  "subject_prefix": "repo:your-org/your-repo:ref:refs/heads/main",
  "claims": { "repository_owner": "your-org" }
}
```